`zoom_video_sdk_def.h` is the core header of the Zoom Video SDK for Windows that holds structures and enums. The API reference in the partner-built Zoom plugin lists two more definition headers after it. `zoom_video_sdk_platform.h` contains platform definitions, and `zoom_sdk_raw_data_def.h` contains raw data types. The last file name begins with `zoom_sdk_`, without the word `video` that the other two have.

```cpp
#include "zoom_video_sdk_def.h"              // Structures, enums
#include "zoom_video_sdk_platform.h"         // Platform definitions
#include "zoom_sdk_raw_data_def.h"           // Raw data types
```